Claude Opus 4.7 marks the dividing line between two ways of converting tokens to words, because the current tokenizer arrived with that model. On the current tokenizer, 1M tokens holds roughly 555k words, or about 2.5M Unicode characters. Models that came before it fit about 750k words into 1M tokens. Both sets of figures are approximations, useful for judging how much text a context window can take.